**`anthropic-workspace-id` and the Claude Tag API**

The `anthropic-workspace-id` header has no effect in the Claude Tag API, the beta API for Claude Enterprise organizations that manages Claude Tag in Slack. The API ignores the header because nothing in Claude Tag belongs to a Claude Platform workspace. The key determines what a request acts on. It must belong to the Claude Enterprise organization as a whole, each request applies to that key's organization, and requests never name an organization themselves.